A finance lead rolling out the TRES Finance plugin for Claude Code to her team asks whether she must set anything up before colleagues can send comments about it, and where those comments end up once written.

No extra configuration is required. The plugin's feedback skill, `tres-request-skill-update`, works for any user with a TRES API token. After guiding the user through their feedback, the skill saves it through a tool of the TRES MCP named `save_ai_conversation_feedback`. The TRES MCP is the set of TRES tools that the plugin's skills call. For her rollout, this means the one condition is the token: a colleague who has a TRES API token can report a bug, request a feature or share praise through the skill, and that tool records it.